A team running a product-description generator on the Claude API has been told to keep spending flat, so they crossed off every speedup that carries a price. That rule is stricter than necessary. In the `/claude-api latency-optimize` workflow, the "No extra cost" limit applies to total cost per task, not to each change.

A paid lever, meaning a change that shortens the wait but adds cost, may be tried when it is paired with savings that could bring the total back to today's cost or lower. A smaller model or fewer output tokens are examples of such savings. The workflow tries only the most promising pairings, inside the testing budget the team approved. A pairing counts only if its measured total stays within the limit and quality holds on the project's eval, its scored quality test. Otherwise the lever is described with its price.